**What the recursive `next` test schema returns**

The recursive test schema below triggers `schema_enforcement_failed`, the structured outputs mismatch stop reason on models later than Claude 5.5, and is for that test only.

```json
{
  "type": "object",
  "properties": {
    "next": { "$ref": "#" }
  },
  "required": ["next"],
  "additionalProperties": false
}
```

Its response has `content` that is either empty or holds only thinking, whether or not you stream. Cut-short JSON and strict tool calls therefore go unexercised. The Claude API bills the request like any other.